**Paused in the debugger, and my Claude cache hit disappeared**

*I step through my code slowly. The first Messages API call writes to the prompt cache, I poke around for ten minutes, and the second call writes everything again. The prompt didn't change.*

Ten minutes is longer than the entry lives. Claude prompt caching, which lets the API resume from a prompt prefix it has already processed, keeps entries for 5 minutes by default. Your second request arrived after that lifetime, so there was nothing left to read. Whenever caching acts oddly, compare the gap between calls with the cache lifetime. Send both requests close together to confirm the setup works. If your real traffic has gaps above 5 minutes, Anthropic offers a 1-hour cache duration, which comes at additional cost.